Access Transparency keeps recording while an organization's Compliance API is switched off. The feature logs human access to the organization's data by Anthropic personnel and delivers the events through the Compliance API Activity Feed. Turning the API off removes only the ability to read them. Events from the off period are not lost: the Activity Feed returns them once the Compliance API is turned back on.